**Programmatic tool calling: how long the code waits**

Programmatic tool calling is the Claude Messages API feature in which Claude's code calls your tools. When the code makes such a call, it waits about 4 minutes for the result, so that is the time your application has to answer. The answer must be a final result. Async tools, which let you mark a call with `status: "running"` and finish it later, don't extend the limit, because a call from Claude's code can't be async. You can recognize these calls by a `caller` field on the `tool_use` block that names code execution.